An engineer building a code-review bot enabled Anthropic's ready-made shell and file-editing tools, then wondered why nothing ran. The Claude API response from Claude Opus 5.6 (`claude-opus-5-6`) ended with `stop_reason: "tool_use"`, and no file had changed.

Those tools are Anthropic-schema client tools. The group consists of the memory, bash, text editor, computer use, and browser use tools. Anthropic publishes each schema and trains Claude on it, which spares the engineer from designing one. Execution stays in his application, though. His code has to read the `tool_use` block, perform the requested command or edit, and send another request containing a `tool_result` block whose `tool_use_id` matches the call's `id`. Server tools such as web search and code execution differ on exactly this point: they run on Anthropic's infrastructure and need no handler code in the application.